The short preview of a connector's output is often not all that a cloud session transcript holds. In organizations where Claude can save a connector result to a file, the Claude Enterprise Compliance API returns the path and preview, and saved text follows at the end of the same `tool_result` block. There may be one entry or several, and sometimes none, as when the result was too long to display in the conversation. You can spot these entries by their first line, `[Text from file <path>]`.